The shadow-run is the middle stage in moving a Claude API application to a cheaper configuration. It comes after local testing, where each cost change is kept or reverted on eval evidence, and before cutover, when production switches over. During this stage the winning configuration runs against live traffic. Production spend roughly doubles for as long as it lasts, so it needs an approval of its own, separate from the budget granted for eval runs. Once cutover is done, the eval keeps running.